**New to this, sorry! Voyage AI lists `int8`, `uint8`, `binary` and `ubinary`. Why four, and what does the "u" mean?**

The "u" marks the unsigned member of a pair. These four values of the `output_dtype` parameter, which selects a quantized (lower-precision) output format, form two signed/unsigned pairs:

- `int8` returns a list of 1-byte integers from -128 to 127, and `uint8` returns 1-byte integers from 0 to 255.
- `binary` and `ubinary` also return 8-bit integers, but each one holds bit-packed, single-bit embedding values. The integers are `int8` for `binary` and `uint8` for `ubinary`.

The remaining option, `float`, is the default and is not quantized. Availability depends on the model; the Create text embeddings reference for the Atlas Embedding and Reranking API lists which models support each data type.